# Troubleshooting: Users Cannot Start an MCP Workflow on Demand

**Symptom.** Your application uses a Model Context Protocol (MCP) server, and you have written a carefully tuned workflow for a frequent task. Users want to launch it whenever they choose, but you modeled it as a tool or a resource, so the interface gives them no direct way to start it.

**Cause.** The chosen primitive does not match the need. The high-level guideline for MCP's three primitives runs as follows: tools extend Claude's capabilities, resources supply data for your app's UI or context, and prompts offer predefined workflows to users. A workflow that a person launches falls under the third description.

**Fix.**

1. Define the workflow as a prompt. An MCP prompt is a predefined workflow that is user-controlled, meaning the user decides when it runs.
2. Connect it to a UI interaction. Button clicks, menu selections and slash commands are all ways for users to trigger a prompt.
3. Review your other features for the same mismatch. Good candidates for prompts are predefined conversation starters, common task templates and specialized workflows optimized for specific use cases.

**How the result should feel.** Claude's official chat interface offers a reference point. The conversation starter buttons under the chat input are examples of prompts: the user clicks one, and a predefined interaction begins.

**When this fix does not apply.** If the feature gives Claude an additional capability, keep it as a tool. If it only delivers data to your interface or adds context to conversations, keep it as a resource.